# How to Use /deploy-checklist for a Breaking API Change

These steps apply to the deploy-checklist skill in the Engineering plugin, published in Anthropic's knowledge-work-plugins repository on GitHub.

**1. Install the plugin.**

```bash
claude plugin marketplace add anthropics/knowledge-work-plugins
claude plugin install engineering@knowledge-work-plugins
```

**2. Run the command.** Type `/deploy-checklist` followed by the name of the service or release.

**3. Describe the deploy.** The skill customizes its checklist from what you tell it. State "This is a breaking API change" and it adds consumer notification steps. Mention feature flags if you use them, which adds flag verification steps, and mention any database migration, which adds checks specific to migrations.

**4. Use connected tools where you have them.** If a source control connector is available, the skill tells Claude to fetch the release diff with its list of changes and to confirm that every pull request has been approved and merged. If a CI/CD connector is available, Claude is told to look up build and test status automatically and to confirm a green pipeline before the deploy. These instructions apply only when the matching tool is connected.

**5. Finish the items that follow the release.** The checklist continues past the production deploy with four tasks:

```markdown
### Post-Deploy
- [ ] Confirm metrics are nominal
- [ ] Update release notes / changelog
- [ ] Notify stakeholders
- [ ] Close related tickets
```

Stakeholder notification is a standard Post-Deploy item in the template, while the consumer notification steps are additions that come from describing the change as breaking.